An IT technician preparing to wipe a sales manager's laptop assumes the chat add-in only remembers attachment names. For Claude for M365 that assumption is wrong: the on-device IndexedDB database `claude-chat-history` keeps some files in full.

Attached images, PDFs, `.pptx` files, and `.potx` files are stored whole. So is every file attached to the chat in Outlook, in a third-party platform deployment, or while code execution is off. The database also retains other files Claude downloads to the device to work with, the files of skills a conversation used, files returned by connectors, and data Claude saves while working. That material can include document content and, in Outlook, email and calendar data from Microsoft Graph. Wiping the device destroys it unless it is exported first.